**Labeling and pairing phase events**

A client showing the stages (phases) of a workflow run in the Claude Managed Agents beta faces two lookups. To print a label such as "Read the contracts", it keeps the `phases` list from `workflow_run.created` and searches it with the event's `workflow_run_phase_id`, since phase events carry no name. To learn which start an end belongs to, it compares the `id` of earlier `workflow_run.phase_started` events with a field that only `workflow_run.phase_ended` has: `phase_started_id`. The run itself is an execution of a program that the session's agent wrote.